**Q: We're moving our Claude integration from Python to Go. Do we lose streaming or tracing by leaving the "main" SDK?**

You keep both. Streaming, retries, error handling, and OpenTelemetry tracing are built into every Anthropic client SDK, so the Go SDK has them just as the Python SDK does. The same holds for TypeScript, C#, Java, PHP, Ruby, and Rust (which is in beta). Each SDK also provides type safety and an idiomatic interface, meaning one that follows the conventions of its own language. Your ported code will therefore look different, since the Go SDK uses context-based cancellation and functional options, but the built-in capabilities for calling the Claude API carry over.